**Hi! I love the Fable models for our long planning sessions. Where can I summarize old messages and still send Fable's earlier thinking back?**

You're describing compaction and preserved thinking, a beta feature of the Messages API, and two Fable models support it with different reach.

Claude Fable 5.1 is listed on the Claude API, Claude Models on Google Cloud (Google managed), Microsoft Foundry (hosted on Anthropic), Claude Platform on AWS and Amazon Bedrock. Its one gap is Microsoft Foundry (hosted on Azure).

Claude Fable 5.2 shares that Azure-hosted gap and is missing from Amazon Bedrock as well. In practice, Bedrock gives you only Claude Fable 5.1, and Azure-hosted Foundry gives you no Fable model for this feature. Requests need the `compact-2026-09-04` beta header.